Code that expects only success or failure from a Claude API Message Batch misses two cases: a request can also end up canceled or expired. Neither needs a `when` clause of its own in Ruby. After `:succeeded` and `:errored` are handled in `case result.type`, whatever remains reaches `else`, where reporting the type itself is enough to tell the two apart. The Claude Ruby SDK names them `:canceled` and `:expired`.

```ruby
case result.type
when :succeeded then puts "[#{entry.custom_id}] #{result.message.stop_reason}"
when :errored then puts "[#{entry.custom_id}] #{result.error.error.type}"
else puts "[#{entry.custom_id}] #{result.type}"
end
```